Kenji owns his logistics company's Claude Enterprise organization. His analysts want the code Claude runs to reach one freight-rate website, and he doesn't want to open the whole internet to allow it.

Owners on Team and Enterprise plans set network access for code execution and file creation, Claude's feature for running code and building files, in **Organization settings > Capabilities**. Once the feature is enabled, four levels are offered:

- **Allow network egress** toggled off
- Package managers only
- Package managers and specific domains
- All domains

Kenji's case fits the third level. Claude can then access package managers plus the additional domains he specifies, and he adds each domain individually to whitelist it. Even with egress off, connectors and artifacts can still send data.